Amara's first draft of a Model Context Protocol (MCP) server hands users a link straight to a code host's sign-in page. A reviewer points out that the link could be forwarded, and someone else might complete it.

The non-normative third-party authorization example in MCP version 2026-07-28 routes the user differently. It uses URL mode elicitation, where a server asks the user to open a web address, and that address points to a connect route on the MCP server itself, such as `https://mcp.example.com/connect?...`.

When the browser loads the connect route, the server makes two checks. It confirms that the user is logged into the MCP server or the MCP authorization server, and it confirms that the user of the elicitation matches the user of the browser session. Only then does it redirect the browser to the third-party authorization endpoint, which for Amara is the code host's.